**Q: I'm new to the Claude API. After I send a message, is there any way to tell which tier handled it?**

Yes. Every Message object returned by `POST /v1/messages` has a `usage` object for billing and rate-limit information, and inside it is a field named `service_tier`. It tells you whether the request used the priority, standard or batch tier, with one of three string values: `"standard"`, `"priority"` or `"batch"`.

For a request that ran on the priority tier, that part of `usage` reads:

```json
"service_tier": "priority"
```

The field is also allowed to be null, so code that logs it or branches on it should handle four cases: the three tier names and null.